**`requested_not_driving`**

`requested_not_driving` is the field that matters in the `parametric_check` object of the claude-for-manufacturing variant manifest, according to the contract. It lists parameters the engineer wanted to vary that are not actually driving dimensions in the model. The variants depending on such a parameter could not be generated, and the manifest has to say which rather than silently producing fewer rows.

```yaml
requested_not_driving: ["hole_pattern"]
```